**Q: My Claude Managed Agents agent has to read a page at a URL that I hand it. It never has to go looking for pages. What should the web part of the toolset look like?**

Start from the recommended baseline for `agent_toolset_20260401`, where both web tools are listed and off:

```yaml
configs: [{name: web_fetch, enabled: false}, {name: web_search, enabled: false}]
```

Then flip only the tool your job names. Reading a URL is what `web_fetch` does, while `web_search` is for finding pages, so yours becomes:

```yaml
configs: [{name: web_fetch, enabled: true}, {name: web_search, enabled: false}]
```

Keep both entries written out instead of relying on the API default, because a bare toolset declaration enables both web tools. A concrete need like yours justifies `enabled: true`. An open-ended or general-purpose job does not, and such an agent keeps both off.